Hana maintains infrastructure for a game studio. One memory document sends an extra beta header value of its own, and one morning the API stops accepting that value. She wants to fix it without rebuilding the document.

The setting is the optional `betas` list on `anthropic_beta_bedrock_memory`, the Anthropic Terraform provider's resource for a text document in a memory store. It holds values to send in the `anthropic-beta` header. These come in addition to `managed-agents-2026-04-01`, which is always sent, and to the provider's own `betas`, so Hana never needs to list `managed-agents-2026-04-01` herself. Changing only this list updates the resource in place. When the API stops accepting a value, the fix is to correct the list and then run:

```shell
terraform apply -refresh=false
```

Hana removes the rejected value and applies with that flag.